Plan mode in Claude Code shows you the file list before any edits happen. It suits larger or riskier changes, such as a multi-file refactor of a payment module to support multiple currencies. The order of events is what matters: the list of files Claude would change comes first, and the edits have not yet been made when you see it.